**Custom roles that grant no product access**

Custom roles on Claude Enterprise plans define which features a member can access, and they govern members whose role is set to "Custom." If a member's roles don't grant any product access, the member lands on their settings page when they sign in. No products are available for them to use.